`web_fetch` on self-hosted Claude Managed Agents accepts URLs from four origins only: a user message, a custom tool result, a search result, or a page that was fetched. A system prompt, a file and an MCP tool result are not among them. When a URL shows up solely in one of those three places, send it in a user message so that the agent can fetch it.